Effort was a stronger speed lever than showing elapsed time for a single Claude Opus 5.5 agent on the Claude API, and it cost more quality. Moving from `medium` to `low` saved more time and cost than adding a time-matters sentence and an elapsed-time clock. On DRACO (deep research), the score fell 13.3 points and typical-task time fell 84%. On Humanity's Last Exam (HLE), the figures were 3.4 points and 30%. On Anthropic's internal physics set, the agent lost 14.0 points and took 47% less time.